# Two Silent Failures Compared: Missing Callbacks and Missing Video Frames

Some problems in the Zoom Meeting SDK for Windows show up as an absence of output. The troubleshooting guide in the Zoom plugin for Claude describes two such cases, each with its own checklist.

**What is observed.** In the first case, `SetEvent()` has been called but the callbacks never execute, so authentication or meeting status changes produce no output. In the second, raw video is missing: `onRawDataFrameReceived()` stays silent, or `onRawDataStatusChanged()` fires while no frames come through.

**What the checks cover.** The callback checklist concerns the Windows message loop and the listener object. The loop has to be running. The listener pointer has to remain valid rather than being deleted prematurely, and the listener should be allocated with `new`, since the SDK manages its lifecycle. The video checklist concerns setup: calling `StartRawRecording()`, subscribing through `Subscribe(userId, Raw_Video_On)`, implementing `IZoomSDKRendererDelegate` correctly, creating the raw data helper with `CreateRawdataRenderer()`, and setting the renderer delegate with `setRawDataResolution(...)` and `subscribe(...)`.

**Where timing matters.** Both lists contain an ordering rule. A listener must be set before SDK methods are called, whereas `StartRawRecording()` belongs after the meeting has been joined. The guide illustrates the listener rule with authentication:

```cpp
// Correct
authService->SetEvent(authListener);
authService->SDKAuth(authContext);

// Wrong: too late
authService->SDKAuth(authContext);
authService->SetEvent(authListener);
```

In the second version the listener is attached after `SDKAuth()` has already been called, and the guide marks that as too late for the callbacks to work.